The `tool_changes` of a `compaction` block (the block that replaces the messages it summarizes) can record that a tool was removed. When an Anthropic Go SDK tool runner starts from such a block made elsewhere, and the removed tool is also among the tools passed to the runner, the two sides disagree: the API applies the removal for the model, but the runner does not refuse the tool locally. Call `RemoveTools` for that tool; it requires the `inline-tools-2026-09-15` beta.

```go
runner.RemoveTools(dbQueryTool)
```